**"Migrate accounts using your domain" toggle**

"Migrate accounts using your domain" is the toggle that turns on domain capture for a Claude Enterprise organization. An admin finds it by opening Organization settings > Organization and access and scrolling down to Security. It is an organization-level setting that enforces one policy: no non-Enterprise accounts can exist on the verified domain. Domain capture cannot be reversed after it is enabled. The admin UI shows a prominent confirmation first, and the admin should have the prerequisites fully in place and the affected accounts reviewed before proceeding.